**The Add key dialog in the Claude Console never asked me to choose a provider. Did I skip something for Google Cloud KMS?**

Probably not, because the provider prompt is conditional. To add a Google Cloud KMS key as a customer-managed encryption key (CMEK) on Claude Platform:

1. Under **Encryption keys** on the Data retention page, click **Add key** and type a **Display name**.
2. If a provider is requested, pick **Google Cloud KMS** and click **Continue**.
3. Confirm that your key carries the **Organization label** the dialog box displays.
4. Paste the key's full resource name into **Key resource name** and click **Add**.

The resource name has this form:

```text
projects/<your-project-id>/locations/<region>/keyRings/<your-keyring-name>/cryptoKeys/<your-key-name>
```

Verifying the key and attaching it to a workspace come afterward.